For validation reports on an investment firm's models, two tasks are reproducing a model's results and checking its documentation against its code. Anthropic's guide "The AI investment firm" assigns both tasks to Claude Code and specifies that it has read-only access while doing them. The description appears in the guide's chapter on risk management in the middle office.